# How to send Web Fetch through your own MCP server

Web Fetch is the built-in Claude Desktop tool that retrieves a URL. In Claude Desktop on third-party (3P), you can have an MCP server that you run retrieve every page instead.

**1. Point Web Fetch at your tool.** In `managedMcpServers`, add `replacesBuiltinTools` to the server's entry, whether it is remote or local. Use the fetch tool's name exactly as the server lists it:

```json
"replacesBuiltinTools": { "WebFetch": "fetch_page" }
```

**2. Match the expected contract.** The tool gets the page's `https` address in an argument called `url` and sends the page back as text. If any deny or ask rule names a site, as `WebFetch(domain:example.com)` does, the tool must also return the page's final address as `destination_url` in its structured content. Without that field, every fetch fails.

**3. Enforce host limits in the server.** Claude and users keep seeing Web Fetch in the Claude and Code tabs, but your server now chooses which hosts are reachable, private addresses and redirect targets included. Neither `allowedEgressHosts`, the egress allowlist, nor the sandbox restricts these fetches, and that holds even when the list is unset or empty.

**4. Close the direct path.** Add `"WebFetch"` to `disabledBuiltinTools` as well. Sessions using your tool keep Web Fetch. The entry takes the tool away only where Claude would fetch directly: on versions that ignore the key, in Claude Code in the terminal when it follows your console settings, and for users whose permission policy omits the server. Any permission policy with its own `disabledBuiltinTools` needs `"WebFetch"` in it too.

Expect older Claude Desktop versions either to ignore `replacesBuiltinTools` or to switch Web Fetch off.